**Q: My server paginates its tool list, but the MCP Inspector shows everything at once. How do I check the pages individually?**

Turn on **Fetch Lists One Page at a Time** in that server's Server Settings in the web client. While the setting is off, the Inspector auto-aggregates list results across pages on connect, which matches what you're seeing.

With it on, each list loads page 1 only. You get a **Load next page** control and an *N pages loaded* status.

To try it against a known case, use the Inspector's fixture `test-servers/configs/pagination-http.json`. It paginates 12 tools, resources and prompts into three pages each.